**Decision guide: what you can do with Claude gift subscriptions right now**

A Claude gift subscription is a plan bought by one person for another to redeem. Find the situation that matches yours.

| Your situation | What applies |
|---|---|
| You want to buy a new gift and wonder whether your account is misconfigured. | It isn't. Gift purchases are currently unavailable across all accounts, so you have nothing to repair. |
| You hold a gift bought while purchasing was available and want to know what it covers. | It includes full access to every feature of the plan that the giver selected. |
| You hold a gift but have no credit card, or would rather not enter one. | Redeeming a gift requires no credit card from the recipient. |
| You hold two or more gifts and hope to apply them together. | That isn't possible. Recipients can't redeem several gifts at one time, and redemptions can't be stacked. |

The first row concerns would-be givers. Because the pause on purchasing affects every account equally, time spent looking for an account-level fix will not produce a way to buy.

The other three rows concern recipients of gifts that were already purchased. To learn what a particular gift offers, find out which plan was selected, since the gift provides all of that plan's features. A missing credit card is no obstacle to redeeming it. Holding several gifts does bring a limit, because they cannot be redeemed simultaneously or layered on one another.